# Briefing for a Finance Team: Reading Claude Platform Costs by Workspace

**Why costs are split.** Engineering separates projects, environments, and teams into workspaces. Each additional workspace can have its own members, service accounts, Developer API keys, and resource limits, yet billing and administration remain centralized in one Claude Platform organization. Workspace IDs begin with `wrkspc_`, as in `wrkspc_01JwQvzr7rXLA5AGx3HKfFUJ`.

**How you get visibility.** Ask for the organization billing role. It automatically gives you Workspace Billing, the permission to view workspace billing information, across all workspaces. A request for Workspace Billing on a single workspace can't be fulfilled, since nobody can assign that role by hand. Organization admins inherit in the same way, receiving Workspace Admin (management of settings and members) in every workspace.

**What an empty workspace ID means.** Every organization has a default workspace, and the two reporting APIs label it differently:

- The Usage and Cost Analytics API lists its usage and cost under its actual `wrkspc_` ID.
- Reports from the legacy Usage and Cost API put `null` in its `workspace_id`.

A `null` value in a legacy report therefore points to the default workspace.

**Where Claude Code spending is controlled.** Members who sign in to Claude Code with a Claude Console account are placed in a dedicated Claude Code workspace. Two controls apply to it. It is the sole workspace that supports monthly spend limits per user, so a per-person monthly limit can't be set in a project workspace. Claude Code usage is also rate-limited separately, and an admin can cap its share of the organization's limits under Rate limits in the Claude Console at `platform.claude.com/spending/rate-limits`.